Turn-scoped system messages can be stacked. In the Messages API beta enabled by `mid-conversation-system-clear-at-2026-08-21`, several `role: "system"` messages with `clear_at: "next_user_message"` may follow the last user message one after another. All of them render, meaning the model receives their text, and they render in order. Here a reminder is followed by a notice:

```json
[
  {
    "role": "system",
    "clear_at": "next_user_message",
    "content": "Request independent reads in one turn."
  },
  {
    "role": "system",
    "clear_at": "next_user_message",
    "content": "The shell exited with status 137."
  }
]
```